**Q: Which tools does the SketchUp connector expose to Claude?**

A: Three are listed for the Trimble SketchUp connector in the Claude marketplace:

```
build_model
get_docs
save_model
```

The names are written in lowercase with underscores, exactly as shown. They belong to a connector whose stated purpose is to create and iterate 3D models for use in SketchUp. In normal use you set up the connector and ask Claude to create a SketchUp model from a text prompt, an image or another input. Claude generates the model, which you can preview in Claude or open in SketchUp to evaluate, iterate or manually modify.